Four checkpoint operations are available when Claude manages sprites, the persistent Linux computers that the Claude marketplace listing describes as hardware-isolated environments for arbitrary code. Going by the tool names, the operations are create, get, list and restore. In the Sprites MCP server, they appear as `checkpoint_create`, `checkpoint_get`, `checkpoint_list` and `checkpoint_restore`.